**1:1s through Windmill HR in Claude: what's possible?**

The Windmill HR listing names three things for 1:1 meetings. First, the connector can create recurring 1:1s. Second, it can prepare the shared agenda for a meeting and update it. Third, it can check which meetings are coming up. In practice a manager could ask Claude when the next 1:1 with a direct report is, then have Claude update that meeting's shared agenda in Windmill, without leaving the Claude conversation. Notes from 1:1s also feed the context the connector pulls when you draft a performance review.